**Adversarial review in Claude Code**

Adversarial review is a step built into Claude Code. With it, Claude spins up a fresh subagent, a separate agent that took no part in producing the work, and has that subagent examine the output from a new perspective. The thing under review can be code or another work product. A user can request it in a prompt, for example by asking Claude to use a subagent to review a diff against a plan file.